While writing up a fault in his team's pull request automation, a build engineer at a mobile games studio wonders whether to attach his configuration or only describe the symptoms. He uses Claude Code Action, the Claude Code action for GitHub PRs and issues, and the bug report template in the anthropics/claude-code-action repository answers him under the heading "Workflow yml file": "If it's not sensitive, consider including a paste of your full Claude workflow.yml file."

The template asks for the full file, and it words this as a suggestion ("consider") that holds only when the file is not sensitive. The action detects when to activate and selects its execution mode based on workflow context, so the workflow file is relevant to a report. He reads his workflow.yml, confirms that nothing in it is sensitive, and pastes the whole file under that heading.